graphing-calculator is one of the components included in the Graphing Calculator plugin for Claude. Its description says to use it "when someone wants the graph of a formula". The examples given cover a line, a parabola, a sine curve, a circle, an inequality, a polar or parametric curve, and a surface in 3D. The description also names physics and engineering among the fields that such a graphing task may come from.